**Q: My notes say to set "Default teammate model" in Claude Code's `/config` before running an agent team, but I can't find that row anywhere. Where did it move?**

It didn't move; it was removed. Claude Code 2.1.234 (August 17, 2026) took the "Default teammate model" setting out of `/config`. From that release, agent-team teammates used the leader's model, unless the spawn that creates a teammate named a model. That leaves two ways to determine what a teammate runs on. If the spawn names no model, the teammate gets whichever model the leader is using. If you want a particular teammate on a different model, that model has to be named in the spawn. Notes that mention the `/config` row describe versions before 2.1.234.